**Q: When I add files to a project in Claude Desktop on third-party (3P), where on disk do they end up?**

In recent versions, they go by default into a folder for that project under:

```
~/Claude/Projects/
```

This default applies in Claude Desktop 20.3155.0 or later. It also applies in Claude Desktop 19.56994.0 or later where project chats are on, so on a version between those two, check whether project chats are enabled.

The `~/Claude/` folder is in your home directory, outside the application-data directory. You can browse it directly, and it stays in place when the application-data directory is deleted. Include it when you back up a user's data.